**Finding your starting point for customer-owned storage, by platform**

Before creating any cloud resource for Enterprise Frontier Safeguards (EFS), work out which procedure applies to you. EFS is in beta. Its customer-owned storage feature places a workspace's Sealed Safety Data in a bucket that lives in your own cloud account, and the work comes down to creating that bucket, connecting it in the Claude Console, and confirming that Sealed Safety Data arrives in it.

**If you use Claude Platform on AWS,** begin with the EFS setup written for Claude Platform on AWS. The customer-owned storage steps then cover the bucket itself.

**If you use Claude Models on Google Cloud (Anthropic managed),** begin with the EFS setup for that platform, which is a separate procedure.

**If your bucket will be on Amazon S3,** confirm four things first:

1. Someone is an Organization Admin in the Claude Console. That person gets the setup file and connects the bucket.
2. Your organization has access to EFS. When it does, the Console's Programs page lists EFS with a **Configure** button.
3. You have a cloud account to hold the bucket.
4. No automation deletes the bucket, its key or the roles that give Anthropic access.

One more decision belongs at the start: which Anthropic organization the bucket is for. The first use of a bucket ties it to a single organization, and you should regard that as permanent. A company with two Anthropic organizations should not plan to try the bucket in one and later use it in the other.